The turn-scoped batching nudge in a Claude Fable 5.1 agent loop follows the user message that carries tool results, on every round of results. In Python:

```python
BATCH_NUDGE = (
    "First privately list what you need next; then request every item "
    "that doesn't depend on another's result in this one response."
)
messages.append({"role": "user", "content": tool_results})
messages.append(
    {"role": "system", "content": BATCH_NUDGE, "clear_at": "next_user_message"}
)
```

"Turn-scoped" refers to the `role: "system"` entry with `clear_at`, a beta feature of the Claude API that needs the header `mid-conversation-system-clear-at-2026-08-21`.